**Client-side rewrites and their platform counterparts**

A harness usually touches earlier content for one of three reasons: the conversation has grown long, the instructions have changed, or the tools have changed. On Claude API models with preserved thinking (Claude Fable 5.2, Claude Mythos 5.2, Claude Fable 5.1, Claude Mythos 5.1, Opus 5.5+, Sonnet 5.5+ and Claude Haiku 5.5), such a rewrite invalidates every thinking block after the edit point, because each block's `signature` records the top-level `system` prompt, the `tools` and the preceding messages.

For length, the place to look is server-side compaction and context management on the Claude Platform. These supply the shapes that the check honours, on-demand compaction among them. Compaction done in the client is treated as an edit.

For instructions and tools, the relevant feature is mid-conversation system messages and tool changes. Its vocabulary is `role: "system"` messages, `clear_at`, `tool_addition` and `tool_removal`, along with the option to define a tool within a message.

One capability in each group is in beta:

| Capability | Beta |
|---|---|
| On-demand compaction | `compact-2026-09-04` |
| Defining a tool inside a message | `inline-tools-2026-09-15` |

These two betas shape what a migration can fix. Background compaction without the first has no natural append-only form, and neither does a same-name tool definition change without the second.

Platform is a further condition. Availability of the opt-in controls for preserved thinking is stated per platform, so an integration verifies them for the platform where it runs instead of assuming that they carry over from another.